Alt+Enter and Ctrl+J both insert a newline in the input line of `ant beta:sessions connect`, the terminal view that Anthropic's `ant` CLI provides for a Claude Managed Agents session. They are needed because plain Enter does not break the line. It submits whatever has been typed to the session as a `user.message` event.